**Six workspaces, one reviewer. Does she need six tokens to read flagged messages?** We're on Claude Platform and using the Safety Cases API.

One token is enough. On Claude Platform, reading a flagged message listed in a Safety Case is done with an access token that has the `flagged_messages:read` scope, and that token covers every workspace in its organization. This holds even if she obtained it for a single workspace, so don't count on the workspace to narrow what the token reaches.

She needs the admin role in your Claude Console organization to get it. The token comes either from a CLI sign-in on her own computer or, for a workload, from Workload Identity Federation. It can read a message only if one of your Safety Cases lists it. The Safety Cases API is a beta part of the Compliance API.